# Letter to a new teammate: what caching buys us in batches

Welcome to the team. You asked why our nightly Claude jobs use both the Message Batches API and prompt caching, and why nobody quotes a fixed saving.

The Message Batches API takes many Messages requests at once, runs them asynchronously and cuts their cost by 50 percent. Prompt caching marks prompt content with `cache_control` so that requests sharing that content can hit the cache. Each feature has its own pricing discount, and the two can stack, so using them together can save more than using one. Money is only part of it: caching can potentially reduce the processing time of batch requests as well.

The words "can" and "potentially" matter. Requests in a batch are processed asynchronously and concurrently, and for that reason cache hits in batches are provided on a best-effort basis. Nothing guarantees that a given request hits the cache, so both the extra saving and the shorter processing time depend on how many hits a run gets. Users typically see hit rates from 30 percent to 98 percent, and traffic patterns decide where a workload lands in that range.

Timing is one traffic pattern that we can influence. Cache entries have a 5-minute lifetime and then expire. A steady stream of requests is the recommended way to keep entries from expiring, and it raises the likelihood of hits.

When a manager asks you for a forecast, give a range that runs from 30 percent to 98 percent hits, and say that it describes typical experience, with no promise attached.